**Undoing edits while a TypeScript agent is still streaming**

To reverse an agent's tracked file changes in the middle of a response with the TypeScript Claude Agent SDK, keep the result of `query()` in a variable, because you both iterate over it and rewind through it. Record the UUID of each replayed prompt as your latest checkpoint. Once your own test (written in place of `yourRevertCondition`) says to revert, run `await response.rewindFiles(safeCheckpoint)` and exit the loop with `break`.

```typescript
import { query } from "@anthropic-ai/claude-agent-sdk";

const response = query({
  prompt: "Refactor the authentication module",
  options: {
    enableFileCheckpointing: true,
    permissionMode: "acceptEdits" as const,
    extraArgs: { "replay-user-messages": null }
  }
});
let safeCheckpoint: string | undefined;

for await (const message of response) {
  if (message.type === "user" && "isReplay" in message && message.isReplay && message.uuid) {
    safeCheckpoint = message.uuid;
  }
  if (yourRevertCondition && safeCheckpoint) {
    await response.rewindFiles(safeCheckpoint);
    break;
  }
}
```